# Code review: a service account inventory script for the Claude API

A teammate submitted this shell script to list every service account the organization has ever had, archived ones included:

```bash
curl "https://api.anthropic.com/v1/organizations/service_accounts?limit=500" \
    -H 'anthropic-version: 2026-10-21' \
    -H "Authorization: Bearer $ADMIN_API_KEY"
```

**Comment 1: wrong credential.** The List Service Accounts endpoint refuses Admin API keys. Swap in an OAuth access token scoped to `org:admin`.

**Comment 2: `limit` is out of range.** The largest page size allowed is 100 and the smallest is 1. With no `limit` at all, a page holds 20 results. A value of 500 cannot be used to fetch everything at once.

**Comment 3: archived accounts are missing.** The boolean `include_archived` parameter is false unless you set it, so this call leaves archived service accounts out. The stated goal needs `include_archived=true`.

**Comment 4: only one page is read.** The script has to loop, taking the opaque `next_page` value from each response, sending it as the `page` parameter, and ending once `next_page` is null.

Revised version, using `jq` to read the JSON:

```bash
page=""
while :; do
  resp=$(curl -sG https://api.anthropic.com/v1/organizations/service_accounts \
    --data-urlencode "limit=100" \
    --data-urlencode "include_archived=true" \
    ${page:+--data-urlencode "page=$page"} \
    -H 'anthropic-version: 2026-10-21' \
    -H "Authorization: Bearer $ORG_ADMIN_TOKEN")
  echo "$resp" | jq -r '.data[].name'
  page=$(echo "$resp" | jq -r '.next_page // empty')
  [ -z "$page" ] && break
done
```

Here `ORG_ADMIN_TOKEN` holds the `org:admin` access token. The first pass omits `page`, which is optional, and later passes supply the cursor.